**The `controls` list in a security posture response**

`controls` is the array that holds an organization's security controls in the response of the Claude Compliance API call `GET /v1/compliance/organizations/{organization_id}/security_posture`. It is never empty, and it is not paginated, so one request delivers the whole list. Some controls can have no entry at all. One example is a control about a feature that the organization cannot have. For that reason, a control that is missing from `controls` is not a pass.